While documenting the tools her company's sales team could use through Claude, a revenue systems administrator sorted the Klue connector's tool list into groups. Cards, battlecards, win-loss material and deals each formed a tidy set, but a few names were left over and she needed to record them correctly.

Beyond its card, battlecard, win-loss and deal tools, the Klue connector in the Claude marketplace includes three more:

- `klue-answers_match-smart-answers`
- `klue-content_search_klue_content`
- `klue-content_report_data_gap`

Two of them share the `klue-content_` prefix with the win-loss transcript and report tools, although their names do not mention win-loss. The other is the only tool in the connector's list that starts with `klue-answers_`, and it uses hyphens in `match-smart-answers` where the two content tools use underscores. She copied all three exactly as listed.